After a reorganization at a travel company, systems administrator Lucía has a list of group IDs from her Anthropic organization. Some groups need checking, some need edits and a few should disappear. She is scripting the cleanup in Go.

Three methods in the Anthropic Go SDK act on a single RBAC (role-based access control) group, all at `/v1/organizations/rbac_groups/{rbac_group_id}`. `client.Organization.RBACGroups.Get` reads it with GET. `Update` changes it with POST, not PUT or PATCH, and takes an `anthropic.OrganizationRBACGroupUpdateParams` body. Both return `*anthropic.RBACGroup`. `Delete` removes it with DELETE and returns a different type, `*anthropic.DeletedRBACGroup`. `Get` and `Delete` need only a context and the group ID.

```go
group, err := client.Organization.RBACGroups.Get(ctx, rbacGroupID)

// body is an anthropic.OrganizationRBACGroupUpdateParams
updated, err := client.Organization.RBACGroups.Update(ctx, rbacGroupID, body)

deleted, err := client.Organization.RBACGroups.Delete(ctx, rbacGroupID)
```